# Handover Notes for the Shared Mac That Runs Our Memory Worker

This Mac hosts a self-hosted Claude Managed Agents worker (beta), and its sessions attach memory stores, which the worker mounts under `/mnt/memory`. Whoever inherits the machine should know the following.

**How it was built.** An administrator followed four steps in this order:

1. Created `/System/Volumes/Data/mnt/memory` and gave it to the worker's user.
2. Inspected `/etc/synthetic.conf` and added the `mnt` line once.
3. Ran `apfs.util` with `-t` to produce the `/mnt` link.
4. Confirmed the outcome with `ls -ld /mnt /mnt/memory`, and only then started the worker.

Anthropic has tested this arrangement on macOS 26.7.1 using the `ant` CLI worker.

**Ownership trap.** Step 1 used this command:

```bash
sudo mkdir -p /System/Volumes/Data/mnt/memory && sudo chown "$USER" /System/Volumes/Data/mnt/memory
```

`$USER` expands to the name of the person typing. If the worker runs under a different account, put that account's name in place of `"$USER"`.

**Relocating the directory.** Another location is allowed, but the path in the `synthetic.conf` line must change along with it. No location other than `/System/Volumes/Data/mnt` has been tested by Anthropic.

**The quiet failure.** When a session with memory stores stays idle and emits no error event, check this setup. Without it the worker cannot create the store's directory, and so it fails the work item.

**Letter case.** Volumes on macOS are case-insensitive unless configured otherwise, so memory paths that differ only in case collide. Anthropic recommends a case-sensitive filesystem. Moving the worker to a Windows machine is not an option, because it requires a POSIX filesystem and `O_NOFOLLOW` to open memory files.